**Auditing mixed-model conversations for prefix breaks**

A mixed-model conversation is one that a harness routes to more than one model on the Claude API. Checking it for preserved-thinking prefix breaks, where earlier content changed under a replayed `thinking` block, means scanning and measuring every turn. The turn with the switch is not enough. If that request goes down to a model unable to read the blocks, it shows only `model_binding_mismatch`, and an edit made in the same request stays hidden until a later turn, such as the next one on Claude Fable 5.1.